A support engineer at an events company keeps finding the same meeting booked twice after a client resends a request, and attendance counts that jump when one notification arrives two times. A colleague adds that every worker fetches its own access token.

The distributed meeting architecture in the Zoom plugin from anthropics/knowledge-work-plugins covers these under two considerations. For idempotency and dedupe, it requires a caller-provided idempotency key on every create request, and it dedupes webhook events by a stable event key. In its create example the key is an input field, and a repeated key returns the stored result:

```ts
const cached = await deps.idempotency.get(input.idempotencyKey);
if (cached) return cached;
```

For token isolation, the architecture uses a central token broker with a distributed lock, implemented with Redis or a Postgres advisory lock. Services ask the broker for a token through `getToken()`.